A knitting pattern marketplace lets buyers ask Claude which yarn a pattern calls for. Its Go developer has begun a little function that inspects each uploaded pattern PDF and works out what kind of file to declare in the request.

That step is not needed for document input to the Claude API from Go. When a source struct is passed to `anthropic.NewDocumentBlock`, the Anthropic Go SDK sets its `MediaType` and `Type` fields automatically, so the code can leave both unset. The developer supplies only the content:

```go
b64 := base64.StdEncoding.EncodeToString(pdfBytes)

msg := anthropic.NewUserMessage(
    anthropic.NewDocumentBlock(anthropic.Base64PDFSourceParam{Data: b64}),
    anthropic.NewTextBlock("Which yarn does this pattern call for?"),
)
```

The other sources are just as short: `anthropic.URLPDFSourceParam` takes a `URL`, and `anthropic.PlainTextSourceParam` takes `Data`.